**Troubleshooting legal research memos in Claude Cowork**

**The Litigation Legal plugin is not available to add.**
When an admin manages plugins, this one may not be available yet. Skip the step. The plugin is the suggested starting point for a research memo, but the memo prompt works without it.

**You need citations that can be checked against authoritative content.**
Add the CoCounsel Legal (Thomson Reuters) connector. A connector lets Claude work directly with one of your systems; you add one for each tool Claude should use, and you control permissions and access. This one surfaces relevant case law and regulatory guidance from authoritative content, which makes every citation verifiable.

**You are reformatting a chat reply by hand.**
Connect Microsoft 365. The memo then lands as a Word document in your house format and saves to SharePoint.

**The memo overlooks work the team has already done on the question.**
Connect iManage. Claude can then pull prior memos on the same question from the matter workspace, so the new answer builds on existing knowledge.

**The draft does not look or sound like your memos.**
Give Claude an example. Place a memo you like in the working folder, the local folder you selected with **+ Add folder** in the Claude desktop app. Claude follows its structure, citation style and voice.

**You cannot tell where to begin reviewing.**
Add "flag anything you're not confident about" to the prompt. The flagged passages show where to look first.